Two odd mornings turn up in the audit log of a coffee importer's Claude plugins. On Monday every scanned plugin read `scan_unavailable`. On Thursday only the shipment-tracking plugin did.

A security job built on the Plugins API should handle these differently, based on how widely the value appears:

- When every scanned plugin in a response reads `scan_unavailable`, results might be unavailable. Skip the `content_scan` tests for those plugins in that run. Do not count it as a scan change when deciding which reviewed versions to download again.
- When a plugin reads that way while others do not, flag it.
- When a plugin reads that way in several runs in a row, flag it too, so the job needs each plugin's history across runs.

The Plugins API requires an Enterprise Admin API key. It is available to Claude Enterprise organizations, but not Claude Console organizations or those with HIPAA readiness enabled.